**Q: I do the books for a small shop, and month end eats a whole weekend. If I hook Claude up to QuickBooks, what can it actually handle for me?**

Four jobs come with the Intuit QuickBooks plugin in Claude. You can categorize your QuickBooks transactions, and you can match those transactions to invoices and bills. You can also reconcile accounts against bank statements. For reporting, you can pull profit and loss or cash flow. At month end, that means sorting transactions into categories, pairing them with the invoices and bills they belong to, checking accounts against what the bank shows, and then pulling a profit and loss or cash flow view.